Links and buttons on a streetwear shop are uppercase, widely spaced and bold, and visited links change color. Its developer wonders whether "Continue with Claude" should follow the house style.

It shouldn't, since the font and colors of the Claude button are fixed. The button is part of Claude Platform OAuth, a Beta Service that can change and might not suit production. Its text is weight 500 in the system's sans-serif font:

```css
font: 500 0.875rem/1.4286 ui-sans-serif, system-ui, -apple-system, "Segoe UI",
  Roboto, "Helvetica Neue", Arial, sans-serif;
letter-spacing: normal;
text-transform: none;
```

The button's CSS also applies `color: var(--claude-button-text)` and `text-decoration: none` in the `:link`, `:visited`, `:hover`, `:focus` and `:active` states. If one of the shop's own rules overrides these, that rule should be rewritten to skip elements with the `claude-button` class.